**Claude Meetings: Questions and Answers**

*When did Claude Meetings come out, and which plans get it?*

Anthropic announced on November 12, 2026 that Claude Meetings was available in beta. The announcement described it as rolling out on two account types, Claude Team and Claude Enterprise. Claude Meetings is the feature that lets a team add Claude to a Google Meet call, where it writes the notes and action items. Team and Enterprise are the only plans the announcement named, and it noted that during the beta some organizations, such as those with zero data retention (ZDR), can't use Claude Meetings.

*I'm new to this. Does Claude quietly listen in the background of my Google Meet calls, or can people tell it's there?*

People can tell. With Claude Meetings, which Anthropic released in beta on November 12, 2026, Claude joins a Google Meet call as a visible participant and appears with its own tile in the call. Its job there is to write the notes and action items, so that no one on the call has to. Anthropic also asks users to confirm, before adding Claude, that everyone on the call is okay with being transcribed.

*So it's basically a note-taker and nothing else, right?*

It does more than take notes. When you add Claude to a Google Meet call through Claude Meetings, it writes notes, answers questions, and builds docs live with your team. Anthropic described these three abilities in its November 12, 2026 beta announcement for Team and Enterprise plans. One limit depends on who is present: on calls that include outside guests, Claude still takes notes, but it doesn't reply in the call chat.

*We run Claude on Team for one group and Enterprise for another. My understanding is that Meetings is already on for Team but has to be enabled for Enterprise. Correct?*

Yes, that is how the defaults work. On Claude Team plans, two settings start out on: Claude Meetings itself, which puts Claude in Google Meet calls, and joining calls with outside guests. An Owner can turn either one off. Enterprise plans work the opposite way, and an Owner has to turn each one on. For your Enterprise group, that means switching on Claude Meetings and, separately, joining calls with outside guests if you want both.

*I've got clients joining some of our Meet calls. Will Claude jump into the chat and answer things while they're there?*

It won't. On Google Meet calls with outside guests, Claude Meetings has Claude take notes, but Claude doesn't reply in the call chat. You still get the notes from a client call. Whether Claude can join those calls at all depends on a setting for joining calls with outside guests, which is on by default on Team plans, where an Owner can turn it off, and which an Owner must turn on for Enterprise plans.

*Enterprise org with ZDR. Can we use Claude Meetings?*

Not during the beta. Anthropic's November 12, 2026 announcement says that while Claude Meetings is in beta, it isn't available to some organizations, including those with zero data retention (ZDR), a HIPAA-ready configuration, or customer-managed encryption keys (CMEK). Those three are given as examples of excluded organizations, introduced by the word "including," so the list is not presented as complete. Being on an Enterprise plan doesn't change this for an organization with ZDR.

*I was about to switch on auto-join so Claude shows up at my meetings. Is there anything I'm supposed to do first?*

Check with the people you meet with. Anthropic's Claude Meetings announcement gives this instruction: "Before you add Claude or turn on auto-join, make sure everyone on your calls is okay with being transcribed." The guidance covers both ways of bringing Claude into a Google Meet call, adding it yourself and enabling auto-join, and it asks for agreement from everyone on the calls. Get that agreement first, and then turn auto-join on.